**Default port for self-hosted Managed Agents quickstart?**

*Which address? And does Kubernetes use some other mechanism?*

For the quickstart stack of self-hosted Claude Managed Agents, the address is `http://127.0.0.1:8400`. Set it along with the server API key, from the directory that contains your `.env` file:

```bash
export ANTHROPIC_BASE_URL=http://127.0.0.1:8400
export ANTHROPIC_API_KEY=$(grep '^CMA_SERVER__API_KEY=' .env | cut -d= -f2)
```

Kubernetes uses the same mechanism. You set `ANTHROPIC_BASE_URL` and `ANTHROPIC_API_KEY` to the values for that deployment, and you keep its port-forward running while you make calls.

In either setup, the official SDK and the `ant` CLI read those two variables. Reserve that terminal for the server, and keep Claude Code and `docker compose` out of it because they read the same variables.